# Decision guide: changing direction in a Claude Code session

Claude Code versions 2.1.72 (March 10, 2026) and 2.1.73 (March 11, 2026) reworked several controls for steering a session. The right one depends on what you want to change.

| Goal | Control | Release |
|---|---|---|
| Reword a prompt after interrupting Claude | Up arrow | 2.1.73 |
| Enter plan mode and begin a task at once | `/plan` with a description | 2.1.72 |
| Return effort to the default | `/effort auto` | 2.1.72 |
| Pick an output style | `/config` | 2.1.73 |

**If the prompt was wrong,** interrupt Claude and press Up. Version 2.1.73 improved that key so that it restored the interrupted prompt and rewound the conversation in a single step.

**If the task needs planning,** pass a description, as in `/plan fix the auth bug`. The optional argument, added in 2.1.72, entered plan mode and started immediately.

**If the effort level is off,** use `/effort`. Version 2.1.72 simplified the levels to low, medium, and high, removed max, and introduced the symbols ○ ◐ ●. Version 2.1.73 let `/effort` work while Claude was responding, matching the behavior of `/model`.

**If the output style is wrong,** go to `/config`, because 2.1.73 deprecated the `/output-style` command. That release also fixed the output style at session start for better prompt caching.

Inside `/config`, the keys set by 2.1.72 were Space to toggle a setting, Enter to save and close, and Escape to cancel changes. Press Enter to keep a change.